Tool prefetching removes model calls from the start of a Claude API agent's task. Where the opening tool calls can be predicted, the application executes them itself before any model call and places their results in the first user turn. The prefetched data adds input tokens to every call that remains, and the first call may now think before it outputs anything. A test of prefetching therefore covers the typical wait and the slow tail, plus the time to first visible output if a person is waiting for it.